Prompt caching and thinking block clearing are two Claude API features that cut the cost of thinking from earlier turns. With prompt caching, earlier turns and their thinking are billed at the cache read rate, a price that differs by model; the thinking settings must stay the same for the cache to keep matching. Thinking block clearing takes earlier blocks out altogether. Claude then no longer has that reasoning, and the cache misses starting at the first cleared block.